**Archive Session Thread endpoint (Claude API, Managed Agents beta)**

Archive Session Thread is the Claude API endpoint in the Managed Agents beta that archives one thread of a session. A session thread is an execution thread within a session, and each session has one primary thread plus zero or more child threads. The route is:

```
POST /v1/sessions/{session_id}/threads/{thread_id}/archive
```

Both `session_id` and `thread_id` are string path parameters. The example requests for this endpoint carry no request body, so the URL alone identifies the thread to archive.